**Q: What's the first thing an advisor sees in a brief from the estate-and-tax-brief skill?**

The brief opens with a recap of what has happened since the last client meeting. Step 1 of the estate-and-tax-brief skill, part of Anthropic's Claude for Financial Advisors plugin, is titled "Since We Last Met — CRM Context". It tells Claude to query the household's CRM (such as Wealthbox, Redtail or Salesforce) for the most recent meeting notes and for open action items related to the estate plan, meaning trust funding, titling and beneficiary designations. That recap is placed first so the advisor can see what has changed, or hasn't, before reaching the current comparison between what the estate plan intends and what the accounts show.